**Q: Our Android APK ballooned after we added the Zoom SDK. What's the first thing I should change in Gradle?**

Start with ABI filtering, which means building only for the CPU architectures you need. According to the SDK Size Optimization guide in the Zoom plugin of Anthropic's knowledge-work-plugins repository, this is the primary method Zoom recommends for reducing APK size. Set `abiFilters` in the app module's `build.gradle`:

```gradle
// build.gradle (app module)
android {
    defaultConfig {
        ndk {
            abiFilters 'arm64-v8a'
        }
    }
}
```

That setting targets modern devices only. For broader device support, replace the line with `abiFilters 'arm64-v8a', 'armeabi-v7a'`, which keeps both architectures in the APK and makes it larger.